**Three outcomes of the `thinking` field on Claude Sonnet 5**

The `thinking` field in a Claude API request leads to one of three results on Claude Sonnet 5. Omitting the field gives the default, adaptive thinking. The first form below switches thinking off entirely. The second form, called manual extended thinking, is unsupported, and the request returns a 400 error.

```text
thinking: {type: "disabled"}
thinking: {type: "enabled", budget_tokens: N}
```